Approve Connector Request (beta Connectors API, Claude Enterprise only) works in steps that each take effect on their own. A `503` therefore means the call may have stopped part of the way: a Connector it enabled stays enabled, members it approved stay approved, and repeating the call finishes it. When the `503` carries the error code `block_not_removed`, everything except removing the Connector Request Block was done. Repeat the call or delete the block to finish.